**Controlling where automated web requests go**

Daniel runs IT for a game studio. Several teams have Claude Code post event data to web addresses automatically, and he reviews those addresses by reading config files. He wants a fixed list of approved destinations and control over which environment variables end up in request headers.

These are Claude Code HTTP hooks, which send an event's JSON as a POST request body to an endpoint. Two allowlists limit them:

- When `allowedHttpHookUrls` is defined, Claude Code runs an HTTP hook handler only if its URL matches the merged allowlist.
- When `httpHookAllowedEnvVars` is defined, only the environment variables named on it are interpolated into hook headers.

Placement matters. To cover the hooks his organization deploys, Daniel sets both in managed settings. To cover other hooks, the allowlists can be set in any settings file.